A build engineer maintains hooks, the commands that Claude Code runs on events in a session. Two things bother him. He keeps having to quote the path placeholders in his commands, and when his check after a tool call rejects the result, he wants Claude to learn why and carry on.

Claude Code 2.1.139 added a hook option for each. The `args: string[]` field, called exec form, spawns the command directly without a shell. Because no shell is involved, path placeholders never need quoting.

The second option is `continueOnBlock`, a config option for `PostToolUse` hooks. When he sets it to `true`, Claude Code feeds the hook's rejection reason back to Claude and continues the turn. His check can then reject a result with an explanation, and Claude receives that explanation within the same turn.